Spotting threats or unwanted behavior in Claude Enterprise requires visibility into activity logs. Security and IT teams can get that view inside GreyMatter, the ReliaQuest platform, because ReliaQuest built an integration on the Claude Compliance API that carries activity data into it. Setup starts with the organization's Primary Owner enabling the Compliance API under Organization settings > API, followed by creating an access key.